Looking at content and keeping content are labeled differently when Anthropic investigates possible misuse on Claude Platform. A view that forms part of a usage-policy or safety investigation is reported with the reason `safety_review`, while preservation in a Trust and Safety policy-violation investigation is reported as `policy_violation_investigation`. Access Transparency, which reports such actions through the Compliance API, places these values in `reason_code`. That field draws from a closed list, and any code Anthropic adds later will come with an update to the Access Transparency page.